The author of a crossword-construction tool wants the agent's clue notes saved every two seconds, like clockwork, even while the agent is only composing text.

A self-hosted Claude Managed Agents worker (beta) can't be set up that way. The `EnvironmentWorker` option for memory stores, `memory_sync_interval` in Python (`memorySyncIntervalMs` in TypeScript, `MemorySyncInterval` in Go), sets the shortest time between two syncs. Its default is 15 seconds and its minimum is 5, so `memory_sync_interval=5` is the tightest choice.

No timer drives it. The worker looks at the interval after each call to a tool that runs in the sandbox, such as `bash`, `read`, or a custom tool, and syncs if enough time has passed. Any such call counts: reading a word list that has nothing to do with memory can trigger the sync that uploads the clue notes.